User approval can stand between a bootstrap server and the gateway address it sends to Claude Desktop on 3P. The delivered URL waits for the user's consent, except where the server's address came from machine-scoped device management, and `trustBootstrapDelivery` can override this default. No approval step exists for a URL placed in the Enterprise Admin Console, an MDM profile or the local configuration file. The value is the inference gateway endpoint's full URL, stored as a string in `inferenceGatewayBaseUrl` since version 1.2581.0.